The solo founder of a mushroom-foraging guide left the choice of backup model to the platform. Most days that goes unnoticed, yet certain questions still come back declined, with no sign that a second model tried. Her request contains:

```json
"fallbacks": "default"
```

This is server-side fallback, a beta on the Claude API (header `server-side-fallback-2026-07-01`) that retries a refused request on another model. With `"default"`, the category of the refusal might have no recommended model that her account can access, and then the response stays a refusal.

If her requested model has permitted fallback models, she can try naming them herself. They appear in `allowed_fallback_models` when she retrieves the model with the beta at `GET /v1/models/{model}`, and up to three go into `fallbacks` as a list. Naming them won't help for excluded categories, which are never retried.